Members on Claude Desktop 18.57950 or an older version lack two Microsoft 365 tools that Claude for Government introduced in release 2026.12.09.1, and both arrived turned off. Their controls were placed under **Config > Integrations**, on the **Microsoft 365** card, as **Sharing links** and **SharePoint lists and page publishing**.